**Threat model: how the wrong caller could gain a role**

Scope: a self-hosted Claude Managed Agents server that accepts OpenID Connect tokens through an `auth.issuers` entry. Each item under `roles` ties a `group` to a `role`, for example `cma-admins` to `admin` or the pattern `"eng-*"` to `developer`.

**Threat 1: an outsider holds a token for your audience.** Google, GitHub Actions, and similar providers sign every customer's tokens under one issuer URL. Matching `issuer_url` and `audiences` therefore proves nothing about membership in your organization, and the two example mappings above are unsafe there. The `roles` entries are the only barrier. Point `groups_claim`, the field that picks the claim compared with `roles`, at values that only your callers possess: `repository_owner_id` for GitHub Actions, `sub` for Google, whose tokens carry no groups.

**Threat 2: a lookalike address.** A personal account can be registered under a company address, so `email` must never be the matched claim on such a provider.

**Threat 3: a loose match or fallback.** On a shared provider, write each permitted value in quotes as a `group`, with no `*` or `?`. Remove all other `roles` entries and leave `default_role` unset.

**Threat 4: an overly broad administrator.** An `admin` can start a session that uses any user's vault, which exposes every user's MCP tokens to that group. Map `admin` to exact group names, and only to groups trusted that far.

**Threat 5: a bypassed list.** When your own authorization service replaces the built-in roles, the server ignores `roles`. The protections from threats 1 to 3 then have to exist in that service, which must turn outsiders away itself.